**I want to leave my desktop running Claude Code, just waiting, so I can connect from my phone on the couch later. What do I run?**

Use Remote Control's server mode. Change into your project directory and run:

```bash
claude remote-control
```

The shorter `claude rc` is an alias for the same command. The process keeps running in that terminal and waits for remote connections. It prints a URL that you open on another device, and pressing spacebar brings up a QR code that you can scan with your phone. Once a remote session is active, the terminal reports connection status and tool activity. Claude still runs locally throughout, so the computer must stay on and the `claude` process must keep running.